To show a card before the model finishes its tool call, anthropics/commerce-agents emits `ui_partial` events, later replaced by a `ui` event with a matching `stream_id`. A new one goes out on each change of `partial_signature`; `eager_partial_frames` on the config sends every visible change. Arguments stream because `with_eager_input` (`commerce_common/prompt_assembly.py`) marks the tool `eager_input_streaming`, and `parse_partial_json` reads the buffer, omitting an unfinished string and its key. Streamed text that is not JSON gives the model an error result without ending the round. This progressive rendering applies to component specs that have an `enrich_partial` hook.